Server-side `fallbacks` is a request field that is in beta on Claude Models on Google Cloud (Anthropic managed). Support includes the `"default"` form on Claude Sonnet 5.5, which goes with beta `server-side-fallback-2026-07-01`:

```json
{ "fallbacks": "default" }
```

Should the API reject the field, remove it from the request and use the SDK's `BetaRefusalFallbackMiddleware` in its place.